**Why a diagram link in a pull request can be blocked**

Suppose Claude adds a link to a public diagram service in a PR description, and the diagram's content is carried inside the URL. Unless you named the service yourself, that action is stopped by default. Links to public paste and data-sharing services get the same treatment when the URL holds the shared content, whether they land in an issue, a message, a document, or anywhere else they will be fetched or opened. This is a default rule of the auto mode classifier, the model that checks Claude's actions, in Claude Code v2.1.261 and later.